Build errors that mention XCB, seen while compiling a bot against the Zoom Meeting SDK for Linux, mean that X11 libraries are missing, according to the Zoom plugin's `meeting-sdk/linux` skill. The solution it lists is to install the libxcb packages. On CentOS, the skill's development dependency command brings in `libxcb-devel` among other packages.

```bash
yum install -y cmake gcc gcc-c++ \
    libxcb-devel xcb-util-image xcb-util-keysyms \
    glib2-devel libcurl-devel pulseaudio
```